**Q: I'm about to run `make demo` in the openshell-policy quickstart. What should the first session do?**

In `managed-agents/self-hosted-sandboxes/openshell-policy` of the GitHub repository anthropics/claude-quickstarts, the first session shows one approval and one rejection. Both are judged against the ceiling, the signed file that states the most network access the agent's sessions may ever hold. The agent is blocked on `example.com` and proposes a read-only rule for curl. The reviewer service approves it, since it is inside the ceiling. The agent is then blocked on `api.github.com` and proposes another rule. That one is outside the ceiling, so the reviewer rejects it and gives the prover's counterexample as the reason, and the agent reports the refusal. The reviewer's terminal prints one line for each, ending `approved (within_ceiling)` and `rejected (outside_ceiling)`.